A wholesale coffee roaster is about to let its agent issue refunds through an in-house function, with the SDK executing the calls. The project's lockfile has pinned `@anthropic-ai/sdk` for many months, and the developer sees no reason to touch a dependency that works.

There is a safety reason to update it first. The plan relies on the Claude Managed Agents session tool runner in TypeScript, `client.beta.sessions.events.toolRunner`, which is meant to run allowed custom tool calls, send their results and reconnect. An older version of that runner can run a call that was denied. For the roaster, that could mean a refund going out despite a refusal.

The fix is to use the latest `@anthropic-ai/sdk`. Updating does not hand approvals to the runner: the app's own event loop still answers `agent.custom_tool_use` events whose `evaluated_permission` is `"ask"` by sending `user.tool_confirmation` with `"allow"` or `"deny"`.